`ThinkingConfigDisabled` asks the Claude API to answer without thinking when it is assigned to `Thinking` in the Anthropic C# SDK. Acceptance depends on the model and on the effort level set through `OutputConfig.Effort`:

- Claude Opus 5.6, Claude Sonnet 5.6 and Claude Opus 5.5: a 400 at every effort level.
- Claude Opus 5 at `high` or lower: accepted.
- Claude Opus 5 at `xhigh` or `max`: a 400.

Only Claude Opus 5, among these four models, has any effort level at which the class works.